To let an agent in Claude Managed Agents (beta) post to Slack with a vaulted secret, call `chat.postMessage` with a bot token in `Authorization`. An incoming-webhook URL won't work, because its secret sits in the URL path. The limit comes from how `environment_variable` vault credentials are substituted: the placeholder seen in the sandbox is replaced with the real value in headers and body, and never in the path. Any other endpoint with its secret in the path needs header-based auth too.